Marcus, a backend engineer at a logistics company, is connecting his Python service to a web data provider. He lets Claude Code write much of the connecting code, and he wants the agent to have the provider's recommended practices available when it does.

His provider is Bright Data, and the Bright Data plugin for Claude Code includes background skills for this purpose. They provide best-practice references for five Bright Data offerings: Web Unlocker, SERP API, Web Scraper API, Browser API and the Python SDK. The plugin's marketplace listing says that these references ensure "your agent writes correct, efficient integration code". That is the listing's own claim. For Marcus, the Python SDK reference matches the language of his service, and the other four cover the products that he may integrate.